**The staging rehearsal**

A staging rehearsal is a practice run of the Agent Sandbox `v1beta1` move on a staging cluster, done before the same steps touch the real self-hosted Claude Managed Agents deployment. It matters because sandboxes can stop working throughout the stretch that begins with the Google Kubernetes Engine (GKE) cluster upgrade and lasts until the move ends. After rehearsing, schedule the real move for a time when few sessions are running.